The more-gohighlevel-tools skill is included in the Task Manager for GoHighLevel plugin in the Claude marketplace. It reads or changes any part of GoHighLevel other than tasks, and it can show everything MakeBox is able to do there. Its description says to use it when no other installed skill fits, and adds that it should always be used before the first tool call.